A staff attorney at a university legal clinic is tired of tools that tell her to escalate to a general counsel her clinic does not have. She wants advice that names the right person.

The cold-start-interview skill of the employment-legal plugin, in Anthropic's claude-for-legal repository, asks for the user's practice setting, meaning where they practice. The options are solo or small firm (no hierarchy), midsize or large firm, in-house, government/legal aid/clinic, or a practice that fits none of these.

The answer matters because it feeds the escalation framing of every skill in the plugin, that is, how each one phrases handing a matter to someone else. In-house users get "loop in GC," where GC means general counsel. Solo and small-firm users get "call outside counsel." Clinic users get "route to supervising attorney." She picks government/legal aid/clinic and gets the last wording.